**Reader question: "My tunnel exists, so where do I find it?"**

> I created an MCP tunnel in the Claude Console for our internal wiki's MCP server. I looked for it among the connectors in claude.ai and found nothing. How does Claude get to use it?

Tunnels created through the Console are not offered as claude.ai connectors, so that search will stay empty. An MCP tunnel on Claude Platform, currently a research preview, serves two other surfaces: Claude Managed Agents and the Messages API. Either one can reach your server only once the tunnel is active, which takes an active CA certificate and a connected tunnel stack (cloudflared plus Anthropic's proxy, running in your network).

For Managed Agents, open the Sessions page at `platform.claude.com/sessions` and start a session. Pick **Create new agent**, because that choice is what lets you edit the MCP server list. Under **MCP servers**, click **MCP server** and expand the dropdown. Tunnels sit at the top, ahead of the public connector catalog. Yours shows up there if it belongs to the session's workspace and has one or more active certificates.

Selecting the tunnel brings up two fields. **Subdomain** is the name your proxy routes to a particular MCP server, here the wiki's. **Path** is whatever that server expects. Read the **Resolves to** line afterwards, since it displays the exact URL.

One step remains if the wiki's server demands OAuth or a bearer token. The tunnel encrypts traffic on its way to the server but never authenticates to it, so supply those credentials as you would for any other MCP server. Should you call it from the Messages API later, the same rule applies, and the MCP connector's `mcp_servers` option for the credential is `authorization_token`.